After a rebrand, an office manager at a design group notices that the parent organization has a new name with a typo in it, and nobody remembers exactly how the old one was written.

The old name is in the Compliance API activity feed. `GET /v1/compliance/activities` returns a `parent_organization_settings_updated` activity when parent organization settings are updated, and its `updates` array lists the changes. Every entry reports two values: `previous_value`, the setting immediately before the change, and `current_value`, the setting immediately after it. For the entry of type `name`, which records a change of the parent organization name, both are strings:

```json
{
  "type": "name",
  "previous_value": "Harbor Design Group",
  "current_value": "Harbour Studois"
}
```

Her administrator reads `previous_value` to recover the old spelling. `current_value` describes the moment right after that change, so a later activity may show a newer name.